Resuming without `--worktree` still puts a Claude Code session back in its worktree under two conditions: the session ended isolated there, and you didn't exit it. A worktree is a separate git working directory with its own branch, and an isolated session is one Claude Code blocks from editing the main checkout. Claude Code returns such a session to the worktree and keeps it isolated. The behavior applies to interactive resumes, to `--continue` and `--resume` in non-interactive mode with `-p`, and to the Agent SDK. Claude Code first verifies the worktree and declines one that fails its check.